In Agent Skills, the file named `SKILL.md` is mandatory for every Skill, the reusable bundle of instructions and optional resources that gives Claude domain expertise. The file begins with YAML frontmatter between two `---` lines, and that block must define `name` and `description`. Markdown follows. Anthropic's template gives the body a title, an Instructions section with step-by-step guidance for Claude, and an Examples section with concrete uses of the Skill.

```markdown
---
name: your-skill-name
description: Brief description of what this Skill does and when to use it
---

# Your Skill Name

## Instructions
[Clear, step-by-step guidance for Claude to follow]

## Examples
[Concrete examples of using this Skill]
```